A Claude Code background session sometimes edits files in place, with no new git worktree created. One cause is how it started: an open session backgrounded through `/background` or `←` continues editing where it already worked. Location is another. Claude makes no worktree if the session sits in a linked git worktree, if the target file does (for example, in one the session or its subagent created using `git worktree add`), or if the write falls outside the working directory. A non-git directory lacking a `WorktreeCreate` hook gets none either. These are the exceptions to worktree isolation.